"Did my change take effect?" asks Suda Kumar, who has pointed her company's support channels at its own runners and wants proof before telling the team.

Claude Tag shows the answer on each channel's admin page. Suda starts a new thread in a matching channel, opens that channel's page, goes to the **Advanced** tab and finds **Environment** under **Sessions**. When a channel rule (a rule that matches channels by name pattern) sets the environment, the line below reads "Currently" and then gives the environment's name and the rule's pattern.

That line can mislead in two cases. In a Slack Connect channel shared with another company, or in a channel where Claude runs with channel-only access, it can name the rule although sessions there don't use the rule's environment. Suda shouldn't treat it as confirmation for those channels.